**`/chrome` and `/claude-in-chrome` in Claude Code**

`/chrome` and `/claude-in-chrome [task]` both relate to Claude in Chrome but do different jobs in Claude Code. `/chrome` configures Claude in Chrome settings. `/claude-in-chrome` is a bundled skill that has Claude carry out a task in your browser, such as testing a page, filling a form, or reading console logs. The skill is available when Chrome integration is enabled for the session, for example with `claude --chrome`, or when Claude Code can offer to install the extension.